# How to make Claude Tag wait for an @-mention in Slack

Claude Tag, the Claude app that you address as `@Claude` in Slack, can reply to messages that nobody addressed to it. The steps to stop that differ for a thread and for a channel.

## In one thread

After its first mention in a thread, Claude follows the entire conversation there and may answer messages meant for other people. Reply in that thread with an instruction such as "only respond when I @-mention you". Claude keeps to it for the rest of the thread.

## In a whole channel

Replies to untagged top-level messages come from the channel's **How Claude participates** setting. Its default is **Respond automatically**, and the value you want is **Only when @-mentioned**. Claude also answers any kinds of untagged messages that someone in the channel has told it to answer.

1. Post this at the channel's top level, not inside a thread:

   ```
   @Claude only respond in this channel when someone @-mentions you
   ```

2. Wait for Claude to confirm. The change covers the whole channel, not you alone.

## When no confirmation arrives

Use the channel's Configure page instead:

1. Find any Claude reply in the channel and open the **Configure** link in its footer.
2. Turn off the **Respond automatically** toggle.
3. Click **Save**.

The Configure page may say that an admin has locked the channel's settings. In that case, ask an admin to turn automatic replies off for the channel. The admin is whoever manages your organization's Claude account at claude.ai, who is often not your Slack administrator.